**Ruby script for Claude on Bedrock: extra `require`, and how do I fix the region?**

*I guessed there'd be a Bedrock-specific file to load, like the separate npm package.*

`require "anthropic"` is enough, and it gives you `Anthropic::BedrockClient`, the Anthropic Ruby SDK's client for Amazon Bedrock. To fix the region in code, pass `aws_region:`:

```ruby
require "anthropic"

client = Anthropic::BedrockClient.new(aws_region: "us-west-2")

message = client.messages.create(
  model: "us.anthropic.claude-opus-4-6-v1",
  max_tokens: 256,
  messages: [{role: "user", content: "Hello, world"}]
)
```

Called with no arguments, the client's default credentials take the region from the `AWS_REGION` environment variable. The `us.` prefix selects the US regional endpoint, so either route must yield a region it covers. Claude Opus 4.6 doesn't support API version `2026-10-21` on `bedrock-runtime`; pin the SDK to the last major version before it.